The Affinity MCP server, which runs locally and connects Claude to Affinity, handles authentication through the Affinity by Canva desktop app. According to its Claude marketplace listing, that authentication is managed by Canva when the user is logged into the desktop app. The user's login in the Affinity desktop app is therefore the condition under which Canva manages it.